`onChatNewMessageNotify`, `onChatMsgDeleteNotification` and `onChatPrivilegeChanged` are the chat callbacks of `IZoomVideoSDKDelegate`, the C++ event interface of the Zoom Video SDK for Windows. All three take an `IZoomVideoSDKChatHelper*` first, followed by the message item, the message ID and delete type, or the privilege. The command channel, which the SDK offers for custom signaling, has two callbacks of its own: `onCommandReceived` and `onCommandChannelConnectResult`. Signatures follow the Windows API reference in the partner-built Zoom plugin of Anthropic's knowledge-work-plugins repository.

```cpp
virtual void onChatNewMessageNotify(IZoomVideoSDKChatHelper* pChatHelper,
                                   IZoomVideoSDKChatMessage* messageItem) = 0;
virtual void onChatMsgDeleteNotification(IZoomVideoSDKChatHelper* pChatHelper,
                                        const zchar_t* msgID,
                                        ZoomVideoSDKChatMessageDeleteType deleteBy) = 0;
virtual void onChatPrivilegeChanged(IZoomVideoSDKChatHelper* pChatHelper,
                                   ZoomVideoSDKChatPrivilegeType privilege) = 0;
virtual void onCommandReceived(IZoomVideoSDKUser* sender, const zchar_t* strCmd) = 0;
virtual void onCommandChannelConnectResult(bool isSuccess) = 0;
```